**The Ticket Types tag of the Zoom Events API**

Ticket Types is a Zoom Events API tag with eight operations in the Events reference of the partner-built Zoom plugin for Claude. Four of them act on ticket types directly. GET on the collection path lists an event's ticket types and POST creates one, while PATCH and DELETE on the path with a `{ticketTypeId}` update and delete a single ticket type.

```
GET    /zoom_events/events/{eventId}/ticket_types                 getEventTicketTypes
POST   /zoom_events/events/{eventId}/ticket_types                 createTicketType
PATCH  /zoom_events/events/{eventId}/ticket_types/{ticketTypeId}  updateTicketType
DELETE /zoom_events/events/{eventId}/ticket_types/{ticketTypeId}  deleteEventTicketType
```